Two teams at an insurer share one long prompt on the Claude API. The voice team hears complaints about silence after a caller speaks, and the web chat team wonders whether shortening the prompt would help them too.

The payoff depends on which wait matters. Time to first token (TTFT) is how long it takes to see any response. In Claude Cookbook tests published November 2, 2026, uncached input added roughly a quarter of a second per 100,000 tokens on Opus 5.5, Sonnet 5.5 and Haiku 5.5. The example agent, on Opus 5.5 at medium effort, had a 0.70-second p90 (90th percentile) TTFT for its phone line, where that delay is a large share. Its chat agent took 6.1 seconds per task at p50 (the median), mostly writing output.

Trimming the prompt can be a significant lever for the voice team and a small one for chat.